**URL and auth for listing environments through Google Cloud?**

On Google Cloud (Anthropic managed), the beta List Environments call goes to `claude.googleapis.com`, with your project and workspace ID in the path:

```bash
curl https://claude.googleapis.com/v1/projects/$ANTHROPIC_GOOGLE_CLOUD_PROJECT/locations/global/workspaces/$ANTHROPIC_GOOGLE_CLOUD_WORKSPACE_ID/invoke/v1/environments \
    -H 'anthropic-version: 2026-10-21' \
    -H 'anthropic-beta: managed-agents-2026-04-01' \
    -H "Authorization: Bearer $(gcloud auth application-default print-access-token)"
```

The location segment is `global`, and the method's own path, `/v1/environments`, follows `/invoke`. For authentication, the bearer token is the access token that `gcloud auth application-default print-access-token` prints, used where the `api.anthropic.com` example puts an Anthropic API key. The version header and the Managed Agents beta header match the ones sent to the Claude API directly.